A 3D printing dashboard gives Claude a tool that starts a print job and reports the outcome. When a job collapses, the printer's camera captures the tangle of filament, and the developer would like Claude to see that picture. The first attempt placed the photo inside a thrown `ToolError`, the Anthropic TypeScript SDK class for reporting tool failures to the model.

That route is closed, because the Claude API rejects an error result containing anything besides a string or text blocks. To put an image of a failure in front of the model, the tool's `run` function returns the image rather than throwing.

```typescript
run: async (input) => {
  const job = await startPrint(input.file); // dashboard code
  if (job.failed) {
    return [
      {
        type: "image",
        source: { type: "base64", data: job.photo, media_type: "image/png" }
      }
    ];
  }
  return "Print finished";
}
```

`ToolError` remains the choice for failures that can be described in words.